**Q: I'm new to the Anthropic Go SDK. How do I create a workspace in my organization from Go, and how do I fetch it again afterwards?**

Both calls are on the `client.Organization.Workspaces` service of the Anthropic Go SDK (anthropic-sdk-go). `New` creates a workspace. It takes a context and an `anthropic.OrganizationWorkspaceNewParams` value and sends POST /v1/organizations/workspaces. `Get` retrieves one workspace. It takes a context and the workspace ID as a string and sends GET /v1/organizations/workspaces/{workspace_id}. Each method returns `(*anthropic.Workspace, error)`, so you handle both results the same way.

Here `client` is your SDK client and `ctx` is a `context.Context`:

```go
var body anthropic.OrganizationWorkspaceNewParams // the new workspace's parameters
created, err := client.Organization.Workspaces.New(ctx, body)

fetched, err := client.Organization.Workspaces.Get(ctx, workspaceID)
```